**What Claude Tag channel instructions are for**

Channel instructions are the rules a person writes for a Claude Tag channel, and they are best for anything that must hold in every thread. Good contents include the channel's purpose, what Claude should pick up without being tagged, when to reply, tone and length, which sources to answer from, where to file things, and who to escalate to. A bug triage channel's instructions might include these lines:

```
Keep replies under six lines; link to logs rather than pasting them.
File confirmed bugs in the tracker with the label from-chat.
```